**I exported `ANTHROPIC_OPEN_TELEMETRY_TRACES_CONTENT_MODE=content` and passed only a tracer provider to my Anthropic Python client. Shouldn't the two merge? My spans have no prompts.**

They don't merge. Once you pass `open_telemetry` to the client, it replaces the `ANTHROPIC_OPEN_TELEMETRY*` environment variables entirely, nested keys included. A nested key that you omit falls back to its default even when its variable is set, so your content mode went back to `metadata_only`. Put it in code too:

```python
client = Anthropic(
    open_telemetry={"tracer_provider": provider, "traces": {"content_mode": "content"}}
)
```

The same override applies in other Anthropic SDKs: `openTelemetry` in TypeScript, Java and PHP, `OpenTelemetry` in C#, the `option.With…()` functions in Go, and `.open_telemetry()` in Rust.